# Self-test: what to check first on a failing MCP tunnel

Each scenario concerns an MCP tunnel in Claude Enterprise. Decide on the first move, then compare it with the answer.

## Scenarios

1. Setup traffic leaves the network through a forward proxy. The setup component fails with a 401.
2. Setup stops with `Each tunnel has its own domain`.
3. An operator brings in a new certificate authority (CA), and setup returns 400 with `maximum of 2 non-archived certificates`. An Owner offers to revoke the older certificate right away.
4. An Owner opens a tunnel's page in claude.ai to create a connect token and finds no **Connect tokens** section.

## Answers

1. Start with the proxy. If it removes the `anthropic-beta` header, configure it to pass the header through. If it doesn't, run setup with a new token: the setup token has stopped being valid, or the stored credential is of another kind, such as a connect token or a Developer API key. A log line with `it has no credential` calls for a new token too.
2. Put your tunnel ID and tunnel domain beside the values on the tunnel's page, and fix the one that differs. Matching values mean that setup stored a wrong domain or ID, which then has to be corrected.
3. Age is the wrong test. The tunnel has reached its limit of 2 certificates, and the one to revoke is one that's unused. The Owner and the person who runs the tunnel stack do this together. Revoking a CA that an install still uses makes that install's requests fail immediately, until an Owner adds the CA again or it's replaced.
4. The tunnel was created during the research preview. Follow the upgrade from research preview.